**Q: Can't find the browser toolset class anywhere in Managed Agents. Am I missing a setting?**

There is no setting to find. The browser and computer use SDK toolsets, the classes in Anthropic's Python and TypeScript SDKs that connect Claude to a browser or desktop through a driver you supply, are not available in Managed Agents. To use them, build on the Messages API, where they have beta status on select models. In Python, you pass your toolset instance in `tools` to `client.beta.messages.tool_runner`, the tool runner that can run the agentic loop for you. The TypeScript equivalent is `client.beta.messages.toolRunner`. The same limit applies to both classes, so switching from the browser toolset to the computer toolset doesn't bring Managed Agents support.